# Timeline of an Installation in the Hello World Zoom App

The Hello World Zoom App, an example in the partner-built Zoom plugin for Claude, authorizes a user through two Express routes. The sequence below follows one installation from configuration to the Zoom client.

**Before any request.** The `.env` file supplies `ZOOM_APP_CLIENT_ID`, `ZOOM_APP_CLIENT_SECRET`, `ZOOM_APP_REDIRECT_URI` (an ngrok HTTPS URL ending in `/auth`) and `SESSION_SECRET` (a random string).

**The user visits `/install`.** The server creates a code verifier from 32 random bytes in hex, derives a code challenge by hashing the verifier with SHA-256 and encoding it as base64url, and creates a state value from 16 random bytes in hex. The verifier and state are saved in the session.

**The browser goes to Zoom.** It is redirected to `https://zoom.us/oauth/authorize` with `client_id`, `response_type=code`, `redirect_uri`, `code_challenge`, `code_challenge_method=S256` and `state`.

**Zoom returns to `/auth`.** The callback compares the returned state with the saved one. A mismatch ends the flow with status 403 and the text "Invalid state".

**The code becomes tokens.** When the states match, the server POSTs to `https://zoom.us/oauth/token` with `grant_type=authorization_code`, `code`, `redirect_uri` and `code_verifier`. A Basic `Authorization` header carries `client_id:client_secret` encoded in base64.

**The app opens in the Zoom client.** The server requests a deeplink, which is a link that opens the app inside Zoom, and redirects the user to it:

```javascript
const deeplink = await axios.post('https://api.zoom.us/v2/zoomapp/deeplink',
  { action: '' },
  { headers: { 'Authorization': `Bearer ${tokenResponse.data.access_token}` } }
);

res.redirect(deeplink.data.deeplink);
```